A `404` keeps coming back when Aiko, a platform engineer at a Claude Enterprise organization, asks the Claude API which connectors members are barred from requesting. She has checked the path, `GET /v1/organizations/connector_request_blocks`, three times and it is correct. The first thing to inspect is her headers. Every request to the List Connector Request Blocks endpoint must include the beta header, and a request without it returns `404`, exactly as if the endpoint did not exist.

```bash
curl https://api.anthropic.com/v1/organizations/connector_request_blocks \
    -H 'anthropic-version: 2026-10-21' \
    -H 'anthropic-beta: ce-connectors-2026-09-16' \
    -H "Authorization: Bearer $ANTHROPIC_API_KEY"
```

The endpoint is part of the Connectors API, which is in beta, available to Claude Enterprise organizations only, and unavailable where HIPAA readiness is enabled.